**Q: What does the hygiene sweep in launch-your-agent's `/wrap-up` check?**

The hygiene sweep is the cleanup step of the `wrap-up` skill in anthropics/launch-your-agent, and it covers four items for a Claude Managed Agent build:

1. It archives finished sessions.
2. It checks the deployment's `initial_events` for literal dates.
3. It checks that the API key only ever lived in `.env`.
4. If there is no golden case yet, it saves a passed run as `evals/case-01/expected.md`.

The sweep is the fifth of the skill's six output steps, coming after "Here's what's next" and before the closing line. The skill has Claude fix silently what it can.